**State-carrying workflow**

A state-carrying workflow is a pattern for Claude Code slash commands described in `advanced-workflows.md`, a reference in the command-development skill of Anthropic's plugin-dev plugin. Its commands maintain state between invocations: one command writes state to a file, and later commands read that file. The reference lists four benefits: persistent state across commands, clear workflow progression, safety checkpoints, and resume capability. Its example uses the file `.claude/deployment-state.local.md`.